**What `tool_use` and `tool_result` do for calls that finish at once**

A `tool_use` block appears in a Claude Messages API response and carries a tool call for the application to read. The `tool_result` block is the application's answer. When the call finishes right away, the application reads the first block and replies with the second. In an async tool loop, which also runs slow tools in the background, a quick tool that fails should still get an answer, so that the error doesn't end the loop. In Python, that answer looks like this:

```python
{
    "type": "tool_result",
    "tool_use_id": tool_use_id,
    "content": "list_packages: the package list could not be read.",
    "status": "failed",
}
```

The `tool_use_id` field identifies the call being answered.